**Q: I've just started using the Commercial Counsel plugin from Anthropic's claude-for-legal repository and I juggle several clients. What can I do with its command for handling matters?**

The command is `/commercial-legal:matter-workspace`, and it has five subcommands. A slug is the short name of a matter.

- `new <slug>` creates a matter workspace, runs a short intake and writes the `matter.md` file.
- `list` prints a table of matters with their status and marks the active one.
- `switch <slug>` sets the active matter.
- `close <slug>` archives a matter.
- `none` detaches from any active matter so that work happens at practice level only.

Opening a matter and then moving into it takes two calls:

```
/commercial-legal:matter-workspace new acme-msa-2026
/commercial-legal:matter-workspace switch acme-msa-2026
```